# When the build artifact is gone: the stored archive as a starting point

Release zips get lost when build machines are wiped or storage expires. For a plugin in a Claude Enterprise organization, the Plugins API still holds each version's files and serves the archive exactly as stored.

Recovery begins by identifying the version. The Python SDK reads one version's record with `retrieve`, whose positional argument is a version ID or the literal `latest`. The `read:plugins` scope on an Enterprise Admin API key covers both this read and the download.

```python
client = anthropic.Anthropic()
plugin_id = "plugin_01Hq3vX8kZcN2mB7pR4tY9wL"

version = client.organization.plugins.versions.retrieve(
    "latest",
    plugin_id=plugin_id,
)
print(f"recovering {version.manifest_version}")

with client.organization.plugins.versions.with_streaming_response.download(
    version.id,
    plugin_id=plugin_id,
) as response:
    response.stream_to_file(f"{plugin_id}_{version.id}.zip")
```

Printing `manifest_version` confirms which release was found. The download receives `version.id`, since that endpoint requires a version ID and `latest` is not allowed there. `latest` resolves to `latest_version_id` at request time. When the version that members are served is wanted instead, the ID to use is the plugin's `served_version_id`.

The recovered file should be opened before anyone relies on it, because a download can end early and still report `200`, with no size given in the response.

An intact archive can also return to the API. If the plugin is organization-owned and sits in a `manual` marketplace, the unchanged zip can be uploaded as a new version with `POST /v1/organizations/plugins/{plugin_id}/versions` (scope `write:plugins`). The condition is that it satisfies the current upload requirements, so having been accepted once does not guarantee acceptance now.